Amazon S3 buckets for Enterprise Frontier Safeguards (EFS, a beta on Claude Platform) go in one of the supported AWS regions, and Anthropic's recommendation is `us-east-1`. A second AWS matter concerns resource control policies (RCPs). If the customer's AWS organization uses them to block outside accounts, the customer should ask early for an exception covering Anthropic's AWS account.